**Q: I'm new to this. During month-end with the Small Business plugin I told Claude to skip a couple of flagged transactions because I didn't have time. I assume those show up again somewhere at the end, right?**

Yes. In Anthropic's Small Business plugin, the close-month skill lets the owner either triage or explicitly skip each flagged item, such as an uncategorized transaction, a suspicious duplicate or a missing receipt. The skill's instructions tell Claude to list, in the closing recap, anything that was skipped rather than resolved. The stated purpose is that the business owner can come back to those items later. If you skipped two missing receipts, the recap should name them.